An analyst at an online furniture store spends Monday mornings pulling visitor, sales and landing page reports out of Google Analytics. He asks whether a Claude plugin offers tools for that data.

OpenSEO, a search engine optimization plugin in the Claude marketplace, connects with Google Analytics and lists nine tools for it:

- `get_google_analytics_audience_breakdown`
- `get_google_analytics_ecommerce_performance`
- `get_google_analytics_key_events`
- `get_google_analytics_measurement_health`
- `get_google_analytics_organic_landing_pages`
- `get_google_analytics_organic_overview`
- `get_google_analytics_page_performance`
- `get_google_analytics_site_search`
- `get_google_analytics_traffic_acquisition`

By name, these OpenSEO tools cover audience, ecommerce performance, key events, measurement health, organic (unpaid search) landing pages, an organic overview, page performance, site search and traffic acquisition. For a store, the ecommerce and landing page tools are the closest match to his weekly reports.